Replacement, in the Claude Tag API (beta, for Claude Enterprise organizations), swaps a Slack channel's settings record for a new one and changes its `slch_` ID. A channel is eligible only when two conditions both hold. It was set up with no settings, for example by Claude's first use, by adding Claude in Slack, or by a request without settings. Nobody has since stored a setting on it or attached a Claude Tag Bundle. A code channel's starting model isn't counted as stored, nor is a reply mode chosen in Slack, even if a read returns it.